**Using Claude Code with a graphical interface**

Not everyone wants to work at a command line. A person who would rather use Claude Code through a graphical interface can download the Claude Desktop app, which makes Claude Code usable with no terminal involved. It doesn't matter whether the computer is a Mac, a Windows PC or a Linux machine, because the Desktop app can be downloaded for each of those three operating systems.